**Where a Claude Enterprise MCP tunnel lives, and which step clears each place**

An MCP tunnel in Claude Enterprise has parts in claude.ai and parts on your own infrastructure. On your side is the tunnel stack, the software installed on a cluster or host to serve the tunnel. That stack goes on running until you remove the tunnel, and the tunnel's tokens and certificate authority (CA) stay on the cluster or host for just as long. Removal is permanent. It has four steps in a fixed order, and each must be complete before the next starts.

| Order | What is cleared | Where | Who acts |
| --- | --- | --- | --- |
| 1 | Custom connectors that point at the tunnel domain | **Organization settings > Connectors** | Owner or Primary Owner |
| 2 | The running tunnel stack | Every install | You |
| 3 | Tokens, then the tunnel itself | **Organization settings > Tunnels** | Owner or Primary Owner |
| 4 | Stored credentials | Every install | You |

Connectors come first. The Owner opens https://claude.ai/admin-settings/connectors and removes each one aimed at the tunnel domain while the stack is still up.

Step 3 contains two separate actions, because archiving doesn't revoke tokens. From https://claude.ai/admin-settings/tunnels the Owner opens the tunnel's page, goes through **Connect tokens** and **Setup tokens**, and picks **Revoke** in each token's three-dot menu. Then the Owner picks **Archive** in the three-dot menu at the top of the page. Archiving can't be undone, and it disconnects the tunnel's clusters and hosts.

Step 4 exists so that a new install doesn't use the old CA again. It applies to each install, and any backup of those credentials is deleted when no install uses the CA.